Every Monday, a materials science professor means to scan the new papers in her field, and most Mondays she runs out of time. Grant deadlines creep up on her in the same way.

Claude Cowork handles chores that repeat. A user sets up a recurring task once, and Claude runs it on the schedule that the user chooses. The professor would define the job a single time and pick a weekly schedule for it.

Anthropic's examples for higher education are a weekly digest of papers in one's field, summaries compiled from one's notes, and reminders drafted from a grant calendar. The first and third match her two problems. Anthropic sums up the division of control this way: "You set the rules. Cowork follows them."